Caps while testing is the set of spend cap rules for Linked billing apps in the Claude Platform OAuth beta. Under it, each person who links an organization while an app isn't live has to set a monthly spend cap of $50 USD or less. The rules reach live apps as well: after you change a live app's name, logo, homepage, or redirect URIs, any change to a customer's cap follows them until Anthropic approves your edit.